`speed: "fast"`, the setting that requests fast mode in a Managed Agents (beta) model config, returns an error on Claude Opus 4.7 and Claude Opus 4.8. Fast mode has been removed for both models. Within Managed Agents, the setting works on Claude Opus 5.5 (Claude API and Claude Models on Google Cloud (Anthropic managed)) and on Claude Opus 5 (Claude API only).